**Where did that setting come from?**

"Why does Claude keep answers short in #kitchen-ops?" a restaurant group's operations manager asks. The developer has been tracking such things in a spreadsheet that is always stale.

The Claude Tag API (beta, Claude Enterprise organizations only) replaces the spreadsheet. Claude Tag is Claude working as a teammate in Slack, and the API does two jobs. It changes how Claude behaves in a channel or workspace, and it audits settings by showing which ones apply and where each comes from.

A channel's JSON has `settings`, which holds only what the channel stores, not what it inherits, and `sources`, which names the level each stored value comes from. A channel's instructions add to its workspace's, so workspaces are worth listing too. In Python:

```python
client = anthropic.Anthropic()

for workspace in client.beta.organization.claude_tag.slack_workspaces.list():
    print(f"{workspace.id}: {workspace.slack.workspace_id}")
```

Changing a channel takes its `id` from this API, not Slack's ID.